**Prompt injection risk for memory stores**

Prompt injection is a specific hazard for memory stores in Claude Managed Agents (beta), because a store attaches with `read_write` access unless you say otherwise. Untrusted input includes user-supplied prompts, fetched web content, and third-party tool output. A successful injection through any of these could place malicious content in the store, and later sessions would treat that content as trusted memory. Set `access` to `read_only` for reference material, for shared lookups, and for every store the agent has no need to modify.